Claude Code Action's basic auto-review example, in the `docs/solutions.md` guide, uses a prompt that names four review priorities and tells Claude where the pull request's code is:

```
Please review this pull request with a focus on:
- Code quality and best practices
- Potential bugs or issues
- Security implications
- Performance considerations

Note: The PR branch is already checked out in the current working directory.
```

The guide's configuration notes likewise state that the PR branch is pre-checked out.